**Q: Where does the retry physically happen when fallback kicks in after a Claude refusal: my process or Anthropic's side?**

That depends on which fallback you pick. Both kinds deal with requests that were refused, which safety classifiers on some Claude models can do.

With client-side fallback, the retry comes from your side. It's a middleware in the Anthropic SDKs, and it resends the refused request to the fallback models that you list.

With server-side fallback, the Claude API does the work. It retries the refused request on a fallback model within the same call, and your code receives one response.

Choose client-side when you want the SDK working through your own list of models, and server-side when you want a single call with a single response.